Which calls succeed when a Claude Enterprise parent leaves the Compliance API off but a linked Claude Console organization has Enterprise Frontier Safeguards? Flagged messages are served by `GET /v1/compliance/review/items/{item_id}`. Safety Cases and Safety Notices come from the endpoints under `/v1/compliance/review/cases` and `/v1/compliance/review/notices`. The Transparency log uses the endpoints under `/v1/compliance/transparency_log/`. The Activity Feed, which includes Access Transparency events, is at `GET /v1/compliance/activities`. Nothing else in the Compliance API works in this state, and the listed endpoints work only with a credential restricted to that organization.